# Pre-flight checklist for a machine that will run the `ant` worker

Use this list before pointing sessions at a self-hosted sandbox in Claude Managed Agents (beta, Claude API). The worker is the `ant` CLI process that executes the agent's tool calls on the host.

- [ ] **Operating system.** The host runs Linux or macOS.
- [ ] **Shell path.** `/bin/bash` exists at exactly that location. On a Mac, that is the system Bash 3.2, and the worker's bash tool uses it no matter which newer Bash Homebrew has installed.
- [ ] **Network.** Outbound HTTPS is allowed; the worker needs nothing more.
- [ ] **Memory stores.** A macOS host has to be prepared first if sessions will use them.
- [ ] **CLI installed.** Pick one method, then run `ant --version`:

```bash
curl -fsSL https://platform.claude.com/install/ant.sh | sh        # macOS, Linux, WSL
brew install anthropics/tap/ant                                   # macOS
go install github.com/anthropics/anthropic-cli/v2/cmd/ant@latest  # Go 1.26.11 or later
```

- [ ] **`PATH`.** After `go install`, the binary is in `$(go env GOPATH)/bin`, which must be on `PATH`.
- [ ] **Variables.** `ANTHROPIC_ENVIRONMENT_KEY` and `ANTHROPIC_ENVIRONMENT_ID` are exported, since the worker reads both.
- [ ] **Working directory.** It exists before launch and is passed with `--workdir`. Otherwise the worker operates in whatever directory you started it from.

Linux hosts use `/workspace`, the location of skills and repositories in Anthropic's cloud sandboxes:

```bash
sudo mkdir -p /workspace && sudo chown "$USER" /workspace
ant beta:worker poll --workdir /workspace
```

A Mac can't create that path on its read-only root volume, so it uses the home directory:

```bash
mkdir -p ~/workspace
ant beta:worker poll --workdir ~/workspace
```

- [ ] **Skills on macOS.** If the agent has skills, its system prompt contains the directory's full path, which `echo ~/workspace` prints.

Once started, the worker stays on and polls until it is stopped.